An organization on Claude Platform that processes protected health information (PHI) can't gain access by accepting terms, and a Business Associate Agreement (BAA) with Anthropic creates no exception. Switching platforms may not help either, because with a BAA neither Amazon Bedrock nor Claude Models on Google Cloud (Google managed) currently offers the feature. These limits belong to Enterprise Frontier Safeguards (EFS), which is in beta.